Priya maintains a help-center chatbot and checks its answers by reading a hundred transcripts every Friday. She wants a grade her script can count. The Claude Cookbook's "Retrieval augmented generation" guide, published July 2, 2024, shows an end-to-end evaluation that fits: a judge model compares each Generated Answer from the system with a reference Correct Answer and returns a verdict in a fixed tagged shape.

```
<content>
<explanation>The Generated Answer is correct. ...</explanation>
<is_correct>true</is_correct>
</content>
```

The reasoning comes first in `<explanation>`, followed by `<is_correct>true</is_correct>` or `<is_correct>false</is_correct>`. Priya can tally the verdicts for an accuracy figure and read only the explanations behind the failures. The guide's recorded run used Claude 3 Haiku for generation and Claude 3.5 Sonnet as judge, so absolute values will differ on current models.